Building a rubric from a known-good artifact is a suggested method for Claude Managed Agents (beta) outcomes, where the rubric is the required markdown document of scoring criteria. It takes three steps: give Claude an example that already meets your standard, ask for an analysis of what makes its content good, and turn that analysis into criteria. The approach often produces better results than drafting criteria with no example to start from.